Members of a Claude Team plan organization stop having to choose between chat and Claude Cowork when one particular feature is on. From that point their conversations begin as a chat, and the up-front decision between the two modes goes away. Anthropic calls the feature that removes this choice Unified Claude, and its changelog announced it as generally available on Team plans.